**Block unmanaged apps**

Block unmanaged apps is one of three options in the Mobile app restriction setting, which controls whether members reach a Claude Team or Enterprise organization from the Claude mobile apps. With this option selected, only Claude for Intune is allowed. Two conditions come with that exception: Claude for Intune is for iOS, and it applies on Enterprise plans that have set it up. The other two options are No restriction and Block all mobile apps.